**Q: Does anything in the requests mark them as coming from self-hosted Claude Managed Agents, and does that marker point to my company?**

Two fields name the server software. A `User-Agent` header with the software's name and version goes on every model call and every request to list models. Some model calls also carry the label `cma-server` in the request body, as `metadata.user_id`.

Neither one identifies your deployment by itself, and the label is the same on every server. Where either field reaches Anthropic, Anthropic can use it to count usage of self-hosted Managed Agents.

Your organization is identified by something else: on calls to the Claude API, the server's credential does that, whatever these two fields contain.